**A column that stays blank**

Viktor looks after Claude Code plugins for a manufacturing firm, where engineers install some from the official marketplace and some from the company's own. He wants cost split by where each plugin was installed from. He switched on detailed names with `OTEL_LOG_TOOL_DETAILS=1`, yet the field is still empty for in-house plugins.

The field is `marketplace.name` on Claude Code's OpenTelemetry cost counter, `claude_code.cost.usage`. It names the marketplace that the owning plugin was installed from, but it is emitted only for official-marketplace plugins and is absent otherwise. Setting `OTEL_LOG_TOOL_DETAILS=1` does not change that.

The variable does make `plugin.name` carry real names, so Viktor can group by that attribute to find spending on the company's plugins, and use `marketplace.name` to pick out the official ones.